**`actor` and `resolved_by` objects**

`actor` and `resolved_by` are two top-level objects in the example response of the Claude API's Get Spend Limit Increase Request endpoint, which retrieves one spend limit increase request. The example gives them an identical shape. Each has `type` set to `"user_actor"`, a boolean `deleted`, and the strings `email_address`, `name` and `user_id`:

```json
{
  "deleted": true,
  "email_address": "email_address",
  "name": "name",
  "type": "user_actor",
  "user_id": "user_01WxYzAbCdEfGhJkMnPqRsTu"
}
```